Anthropic's Enterprise AI Transformation Guide for Retail says an AI customer service pilot builds operational confidence for two reasons: it handles informational queries without touching transactions, inventory or pricing systems, and customers choose to engage rather than having channels replaced. The value the guide claims includes reduced call volume for routine inquiries, 24/7 availability and instant responses. Representatives focus on complex, high-value interactions, and the systems scale during Black Friday and holiday peaks without adding temporary headcount.